A managing director at a small advisory boutique wants to know whether Anthropic has published anything her team could use for the daily grind of slides, valuation work and sale documents. An associate points her to the Investment Banking Plugin.

It sits in Anthropic's `anthropics/financial-services` repository on GitHub, in the folder `plugins/vertical-plugins/investment-banking`. Its README describes it in one line: "Investment banking productivity tools for equity research, valuation, presentations, and deal materials."

The folder path shows what kind of thing it is. The repository's vertical plugins bundle skills, slash commands and data connectors by financial-services vertical, and they can be installed on their own. The repository also carries a warning: nothing in it constitutes investment, legal, tax or accounting advice, and users are responsible for verifying outputs.